Cache writes on Claude Sonnet 5 come at two rates, depending on duration. A 5-minute write is $2.50 per million tokens (MTok), and a 1-hour write is $4 / MTok. Both are higher than the model's $2 / MTok base input price. A cache read is far lower at $0.20 / MTok, or 10% of base input. That percentage describes Claude Sonnet 5, and prompt caching reads on some other Claude models use a different share.